A food truck booking site has one agent that answers menu questions and another that cancels bookings. Only the second should ever hold the cancel permission.

For self-hosted Claude Managed Agents with Keycloak as the authorization server, realm roles control this. Every scope of the MCP server (the server that offers the tools) gets a realm role of its own, and that role is attached in two places. On the client scope's **Scope** tab, the administrator assigns the role. On a user's **Role mapping** tab, the administrator assigns only the roles of that agent's scopes, so the menu agent's user never gets the cancel role.

Skipping the **Scope** tab defeats the restriction, since a client scope with no role goes to every agent. The `default-roles-` role that Keycloak adds to each user can stay.